**Claude batches seem to have two different status fields, and I keep mixing them up. Which one means what?**

They work at different levels of the Message Batches API. `processing_status` sits on the batch object and describes the batch as a whole: it reads `"ended"` when the batch is complete and `"canceling"` after a cancel call. `result.result.type` sits on each individual result and describes what happened to that single request: `"succeeded"`, `"errored"`, `"canceled"` or `"expired"`. In TypeScript, use `processing_status` from `client.messages.batches.retrieve(id)` to decide when to stop polling, and use `result.result.type` inside the loop over `client.messages.batches.results(id)` to decide what to do with each request. An `"ended"` batch can still include requests that errored.